An organization member who asks Claude something during a course at academy.claude.com won't find the exchange later in chat history, because neither Claude Academy nor Claude saves it there. The question and answer also stay out of memory and out of model training. Retention is a separate matter: the organization's existing data retention settings govern it. This handling applies to questions asked through the Claude-powered features that the "Claude in Academy" setting makes available.